**Our network blocks `downloads.claude.ai`. Does that affect staff importing from Claude for Government Web into Claude Desktop?**

Yes. The import that copies conversations and projects from Claude for Government Web (the web app) needs Claude Desktop to download a component, so a block on `downloads.claude.ai` matters for it.

On a network that blocks that domain, administrators should deploy the offline installer for Claude Desktop. Its instructions are in the Windows fleet checklist, under the heading Installer and packaging. Members still need the usual prerequisites afterward: Claude Desktop 4.29.0 or later, a work email that matches their web app account, and 10 GB of free disk space to plan for.